**`sandbox.network.allowLocalBinding` in macOS sandbox guidance**

`sandbox.network.allowLocalBinding` is the setting named in Claude Code's improved sandbox guidance on macOS. The improvement shipped in Claude Code 2.1.281 and covers one situation: a local dev server that can't bind a port. In that case, Claude now points the user to this setting.